**Same level name, different token allocation**

Setting `medium` on a newly adopted Claude model gives no assurance of the token allocation that `medium` had on the previous one, since the allocation behind each level can change between models. The level a model uses by default varies as well. An application that has migrated on the Claude API should therefore not inherit its old value; it looks up the new model's default effort and runs a new effort sweep from there.